**Q: I assumed token counting only takes the messages and the model name. Do I have to strip my other settings out of the request first?**

It takes far more than those two. On the Claude API's beta `POST /v1/messages/count_tokens` endpoint, `messages` and `model` are the core body parameters, and these optional ones are accepted alongside them:

- `system`, `thinking`, `speed` and `output_config`
- `tools`, `tool_choice` and `mcp_servers`
- `cache_control`, `compaction` and `context_management`
- `billing_policy` and `resumption`

You can leave any of these in place when you count. Two of them, `billing_policy` and `compaction`, are accepted by the counting endpoint and then ignored. Also keep in mind that `compaction` cannot be combined with `context_management`.